Remove Federation Rule Workspace is the Claude API endpoint that removes a workspace from a federation rule. It uses the **DELETE** method, and its path holds two IDs:

```
DELETE /v1/organizations/federation_rules/{federation_rule_id}/workspaces/{workspace_id}
```

Here `{federation_rule_id}` identifies the rule and `{workspace_id}` identifies the workspace being removed from it. The endpoint requires an OAuth access token with the `org:admin` scope and does not accept Admin API keys.